**Memo to counsel: the terms behind Enterprise Frontier Safeguards**

This memo collects the contractual points to review before the company requests Enterprise Frontier Safeguards (EFS).

*Status and governing terms.* EFS is in beta. A company receives it under its agreement with Anthropic, examples being the Internal use only terms, the Commercial Terms of Service and the Service Specific Terms.

*Permitted use.* EFS is limited to the organization's internal use until Anthropic approves the company to offer EFS to its customers. A product built on Claude that outsiders use does not bar the company from applying.

*What one filing requests.* On Claude Platform, the application in Anthropic's Verification Portal covers EFS together with Enterprise Data Controls. It also covers an exemption to use Covered Models, the models that require data retention, under Legacy zero data retention (Legacy ZDR), provided the organization has Legacy ZDR already.

*Protected health information (PHI).* Accepting the terms grants EFS only to organizations that don't process PHI. That rule holds on Claude Platform, on Claude Platform on AWS and on Claude Models on Google Cloud (Anthropic managed), and a Business Associate Agreement (BAA) with Anthropic does not lift it. For a company with a BAA, EFS is not currently available on Amazon Bedrock or on Claude Models on Google Cloud (Google managed).

*A statement to withhold.* Where a company holds both a BAA with Anthropic and Legacy ZDR, EFS belongs in a new organization. Such a company must not confirm that its current organization is free of PHI. The prohibition applies to a confirmation entered in the Verification Portal and equally to one given through the account team.